**How the browser use tool's classifiers respond to suspicious text**

Classifiers run automatically when you use Claude's browser use tool (`browser_toolset_20260801`). They scan what the browser returns, such as page text or screenshots, for potential prompt injections, meaning instructions planted in web content. When one is flagged, they steer the model to check whether the instruction really came from you before acting on it. This layer adds to Anthropic's training against injections and applies on supported models such as `claude-opus-5-5`. Isolation, domain allowlists, URL checks and human confirmation remain important.